The `amazon-ads-acos-roas` skill belongs to Amazon Ads Optimizer – Automations.app, a Claude marketplace plugin with 12 Amazon Ads skills. As the listing describes it, the skill both calculates and explains three things for Amazon Ads: ACoS (advertising cost of sales), ROAS (return on ad spend) and contribution-based targets. It works from mature attributed sales as the basis for these figures.